Minutes after a board game rules assistant moved to Claude Opus 5.6 on the Claude API, even a one-line question returned a 400 error. The developer compared request bodies for an hour and found only the model name changed.

One cause lies outside the request. Claude Opus 5.6 requires 30-day data retention unless the organization is eligible to use it with zero data retention (ZDR). Claude Opus 5.5 carries no such requirement, which explains why the old setup worked. On the Claude API, a request that doesn't meet the requirement gets a 400 error. On Claude Models on Google Cloud (Google managed), the same situation produces a 403 error until data sharing is turned on. Anyone using Legacy ZDR or a cloud platform should find out whether retention needs turning on, and do that check before switching models.